The reg-gap-analysis skill in Anthropic's claude-for-legal repository, part of the ai-governance-legal plugin, does not track regulatory changes proactively. It describes itself as the manual version and runs only when a user points it at a change, for example:

```
/ai-governance-legal:reg-gap-analysis "EU AI Act high-risk provisions"
```

For proactive monitoring, it refers users to the `regulatory-legal` plugin. If that plugin is installed, it watches feeds and triggers the gap analysis automatically when something relevant changes.